**Four commands that respond to a new state in the footprint**

Adding one state to the list of places where employees work can change several commands in Anthropic's Employment Counsel plugin. With Washington added, `/hiring-review` begins flagging non-compete attempts in WA, labeled "(unenforceable)" in the plugin's own wording, and `/handbook-updates` asks for a WA supplement. WA rules also start to apply in `/termination-review` and `/wage-hour-qa`. This is a worked example from the employment-legal `customize` skill in anthropics/claude-for-legal, illustrating the downstream explanation Claude gives before confirming a change.